**Q: How do I physically prevent sandboxes from launching while I restore a self-hosted Claude Managed Agents database? Is there one switch?**

The mechanism depends on your platform, and each platform needs action both before and after the restore.

On Kubernetes, scale every `cma-dispatcher` Deployment to 0 before restoring. Pods that are already running continue to run, so stop each sandbox that you suspect individually. After the restore, leave the sandbox chart alone until you're ready for sandboxes, because upgrading it starts them.

On Docker Compose, stop the `sandbox` service before restoring. Afterwards, start the `cma-server` service by itself rather than the whole stack. If your stack uses `docker-compose.scale.yml`, start its load balancer service, `lb`, as well.